A game studio uses Claude to voice characters that players chat with, and a developer is drawing the system diagram. She knows something watches for abuse spread over many conversations, but she can't tell where the examined data lives or whose job it is to follow up.

On Claude Platform, this is automated safety monitoring: automated systems that look for patterns of misuse across many requests. No person sees the content at that step.

The studio's workspace uses Enterprise Frontier Safeguards (EFS), which is in beta, and that settles both open boxes on the diagram. With EFS, the automated systems analyze data stored in the studio's own cloud account. The studio's own team reviews any findings, so the developer should draw that review step on her side and make sure people are assigned to it. The studio can't add its own classifiers to this monitoring.